**Checklist before the first risk detection check**

Work through this list if you administer a self-hosted Claude Managed Agents server and risk detection has not yet run on it. Risk detection works in checks, each of which reviews agent sessions by calling Claude Haiku 5.5.

1. **Look at four weeks of activity.** The very first check reaches back 28 days. Review how much your agents ran over that period, since those are the sessions that the check will review.

2. **Decide which agents need review.** As an administrator, you can select fewer agents for risk detection to review. Narrowing the selection is the control that you hold for lowering spend, so think about it before a 28-day backlog is reviewed.

3. **Tell whoever pays the inference provider.** The inference provider is the service through which your server calls models. Every review's Claude Haiku 5.5 call travels through it, and it is the provider that bills you. The person who handles that account should expect these calls among the charges.

4. **Write down the daily limit with its basis.** Checks stop at a daily spend limit of $2,000 USD. Spend is measured against that limit at list prices, so any estimate of how near you will come to it should use list prices too.

5. **Keep the two controls separate in your plan.** The limit is the point at which checks stop, and the agent selection determines whose sessions are reviewed. If your budget for a day is far below $2,000 USD, the limit alone will not hold you to it, and selecting fewer agents is the way to bring spend down.